**What the clinical-trial-protocol skill excludes from unanticipated problems**

Anthropic's clinical-trial-protocol skill names two kinds of event that are not unanticipated problems (UPs) in protocol Section 8.4. One is an individual serious adverse event (SAE) that is expected and consistent with known risks; the skill says of these, "these are just SAEs, not UPs". The other is a protocol deviation that does not increase risk or affect participant rights. A deviation that does increase risk to participants is among the skill's examples of a UP.